The diagnostic report in Claude Desktop produces a bundle for troubleshooting. An IT administrator who connects devices to Claude for Government can send that bundle to the agency's Anthropic representative when a problem isn't covered by the known symptoms and fixes. The administrator should review the bundle first, before sending it.